# Worked Example: A First Session with the Zoom Video SDK for Web

A developer is building a custom video app in Next.js with the Zoom Video SDK for Web, Zoom's JavaScript library for browser video sessions. She follows the `video-sdk/web` skill of the partner-built Zoom plugin for Claude (anthropics/knowledge-work-plugins).

**Picking sample code.** Among Zoom's official samples under github.com/zoom, `videosdk-nextjs-quickstart` matches her framework. The SDK requires a JWT signature generated on the server, so she also looks at the auth endpoint sample, `videosdk-auth-endpoint-sample`. She sets aside the other four: `videosdk-web-sample` (web sample), `videosdk-react` (React SDK), `videosdk-vue-nuxt-quickstart` (Vue/Nuxt) and `videosdk-zoom-ui-toolkit-react-sample` (UI Toolkit).

**Structuring the code.** The skill's universal formula is Create Client → Init → Join → Get Stream → Use, and it states that understanding this sequence is enough to implement any feature. With `client` already created, she writes the remaining stages, using the skill's `init` example that enables WebRTC mode:

```javascript
await client.init('en-US', 'Global', {
  patchJsMedia: true,
  webrtc: true  // Enable WebRTC mode
});
await client.join(topic, signature, userName, password);
const stream = client.getMediaStream();
await stream.startAudio();
```

**Reading the errors.** During testing she sees CORS (cross-origin resource sharing) errors for requests to `log-external-gateway.zoom.us`. According to the skill, those are telemetry requests blocked by COOP/COEP headers (Cross-Origin-Opener-Policy and Cross-Origin-Embedder-Policy). They are harmless and do not affect how the SDK functions, so she leaves her code unchanged.